**`ccr_agent_proxy_profile_` events**

In Activity Feed event names, a proxy profile is a Claude Tag Bundle, and three events carry that term. `ccr_agent_proxy_profile_bound` is recorded when a Bundle is attached. `ccr_agent_proxy_profile_unbound` is recorded when one is detached. `ccr_agent_proxy_profile_updated` is recorded when a Bundle's instructions, repositories, or plugins change. Attaching a Bundle with the Claude Tag API (beta, Claude Enterprise only) records `ccr_agent_proxy_profile_bound` and nothing else.